Before moving a client's site, a web consultant asks a practical question: when a marketing tool offers hosting, who actually operates it? He has seen products that resell space from another company, and he wants to know whose machines the site would run on.

For Opus Growth, a plugin listed in the Claude marketplace, the hosting is called AI Server. The listing states that AI Server is Opus Growth's own website hosting, "not a third-party host", and that Opus Growth runs the servers and the DNS, the system that points a domain name to a site. So the consultant's answer is that one company, Opus Growth, operates both the servers and the DNS for websites hosted on AI Server.